**A connection fails halfway through a threaded reply**

The network cuts out while Claude's answer is streaming on a message thread, the beta Messages API feature for server-held conversations. No automatic retry follows, even though the SDK thread helper replays the conversation by itself on errors such as `thread_not_found`. Recovery is the application's job, and it takes one call: the helper's send method, invoked without any messages, re-sends the interrupted turn. A related duty applies to healthy streams. Before starting another turn, the application finishes reading the current stream or closes it so that the thread is free.